**Forty-five agents and the limits of a single conversation**

Working alongside 45 agents all the time is more than an interface built around one conversation can handle, according to Block's Bradley Axen, who concluded in October 2026 that orchestrating models requires new tooling. Block expects a future in which several people talk to many agents and the organization assigns routine tasks to efficient models and larger problems to frontier ones. The place where Block already runs multi-agent workflows is its open-source workspace for teams of humans and agents, Buzz.